**Small requests from a tool loop that never set up a thread**

A developer inspecting traffic from a Claude agent may notice that later turns contain only the newest messages, although the code never mentions message threads (beta). Two conditions together produce this: an SDK release that includes the message thread helper, such as Python `anthropic` 2.2.0 or TypeScript `@anthropic-ai/sdk` 1.2.0 and newer, and a platform where threads are supported. Under both, the beta tool runner keeps the conversation on a server-side thread unless told otherwise. Disabling that is decided at construction time, through the runner's `thread` option: `tool_runner(..., thread=False)` in Python, or `toolRunner({ ..., thread: false })` in TypeScript.